Three months after rolling out Claude Design, a product director named Amara wants to know whether interest is holding up. She is an Owner on Claude Enterprise, and her data team would also like the figures in its own reporting.

Analytics > Claude Design, part of usage analytics for Team and Enterprise plans, shows daily, weekly and monthly active users. It also has an active users chart with daily and weekly trends over 1 week, 1 month, 3 months or 1 year, so Amara selects 3 months. Data is shown in UTC and refreshes daily, which matters when she compares dates with her local calendar. Claude Design must be enabled for the organization. For her data team, Claude Design analytics are also available in the Analytics API on Enterprise plans that have the Analytics API enabled.